**Which DocuSign statuses mark a contract as pending**

Two envelope statuses, `sent` and `delivered`, indicate that a DocuSign envelope is awaiting recipient action, according to the contract-review skill in Anthropic's Small Business plugin. When Claude needs to find contracts still out for signature, it filters on one of these values, passing either `{ status: "sent" }` or `{ status: "delivered" }` as the params. The tool that takes those params is `getEnvelopes`, provided by the DocuSign MCP connector.

```
Tool: getEnvelopes
Params: { status: "delivered" }
```